In-house counsel who receive a demand letter have several ways to react: answer it on the substance, send a holding letter, open settlement discussions, or stay silent while keeping a legal hold in place. Those four paths, labeled A through D, are the response options defined in the `/demand-received` skill, part of the litigation-legal plugin in Anthropic's claude-for-legal repository. Claude is instructed to lay out 3-4 of them with tradeoffs and to close with a single recommendation backed by specific reasons.